Finding the models that handle `status: "running"` tool results everywhere is quickest from the shortest platform list for async tools, the Messages API feature for slow tool calls. That list holds Claude Opus 5.5, 5 and 4.8, Claude Sonnet 5.6, 5.5 and 5, and Claude Haiku 5.5. Remove Claude Sonnet 5.6, which Amazon Bedrock omits, and the six left are listed on all platforms offering the feature. Amazon Bedrock (bedrock-runtime) restricts them to InvokeModel, with no Converse or AWS GovCloud support. The seven-model list is that of Microsoft Foundry (hosted on Azure).